**Our app forwards whatever customers type straight into the session. Does the `auto` check know that text isn't from us?**

It treats that text as yours. In Claude Managed Agents (beta), the `auto` permission policy has the server evaluate each tool call partly against your intent, and the content of `user.message` events counts as your intent even when it is untrusted end-user input that you relayed. A customer's message can therefore lead the server to allow a call.

Go through your tools and pick out those you wouldn't let that end user run unreviewed, then set `always_ask` on them so that each call waits for your approval. For `bash`, add this entry to the agent toolset's `configs` array:

```json
{"name": "bash", "permission_policy": {"type": "always_ask"}}
```